# Code review: a Python `fetch_data` tool for the Claude Agent SDK

**Submitted handler body.** This code sits inside an `@tool` function, a custom tool that Claude calls through the Claude Agent SDK's in-process MCP server:

```python
async with httpx.AsyncClient() as client:
    response = await client.get(args["endpoint"])
    data = response.json()
    return {"content": [{"type": "text", "text": json.dumps(data, indent=2)}]}
```

**Comment 1: exceptions go unhandled.** A network error or invalid JSON raises here. The MCP server will convert the exception to an error result and the agent loop will continue, but Claude receives only the raw `str(e)` with no context.

**Comment 2: the status code is never checked.** A non-200 response should come back as an error result, marked with `"is_error": True` so that it counts as a failed call.

**Requested version:**

```python
import json
import httpx
from typing import Any
from claude_agent_sdk import tool


@tool("fetch_data", "Fetch data from an API", {"endpoint": str})
async def fetch_data(args: dict[str, Any]) -> dict[str, Any]:
    try:
        async with httpx.AsyncClient() as client:
            response = await client.get(args["endpoint"])
            if response.status_code != 200:
                return {
                    "content": [
                        {
                            "type": "text",
                            "text": f"API error: {response.status_code} {response.reason_phrase}",
                        }
                    ],
                    "is_error": True,
                }
            data = response.json()
            return {"content": [{"type": "text", "text": json.dumps(data, indent=2)}]}
    except Exception as e:
        return {
            "content": [{"type": "text", "text": f"Failed to fetch data: {str(e)}"}],
            "is_error": True,
        }
```

**Reasoning.** With either version Claude is able to retry, reach for another tool, or report what went wrong. The revised handler matters because a bare exception string may not be enough to choose among those, and that is the situation in which a handler should catch its own errors and describe them.